Beat/miss analysis is Step 5 of the earnings-analysis skill's workflow in the earnings-reviewer plugin (Anthropic's financial-services repository). It explains each key metric that came in above estimates (a beat) or below them (a miss). For a beat, it asks what drove the outperformance, whether it was one-time or sustainable, whether management guided higher going forward, and how the thesis is affected. For a miss, it asks what went wrong, whether the cause was company-specific or industry-wide, whether management is taking corrective action, and what the result means for the thesis.